# Why batched Claude requests fall outside ZDR

Handling Claude requests asynchronously, with results that a developer collects later, depends on storing data. For batches of Messages requests on Claude Platform, that data has a 29-day retention period. Because of this required storage, zero data retention, abbreviated ZDR, does not cover the feature: the Message Batches API is marked as not eligible.